**I tried to find agents and sessions directly on the Anthropic Ruby client and came up empty. What's the setup for Claude Managed Agents, and where do those resources sit?**

They're one level down, under `client.beta`. Start by installing the gem:

```bash
gem install anthropic
```

Then load it and build a client:

```ruby
require "anthropic"

client = Anthropic::Client.new

client.beta.agents        # agents
client.beta.environments  # environments
client.beta.sessions      # sessions
```

So the calls you'll write are `client.beta.agents.create`, `client.beta.environments.create` and `client.beta.sessions.create`. With no arguments, `Anthropic::Client.new` takes credentials from `ANTHROPIC_API_KEY`, `ANTHROPIC_AUTH_TOKEN` or an `ant auth login` profile. Through at least gem version 2.22.0, the client never renews an `ant auth login` sign-in.